A message with several lines, such as a numbered list of follow-up steps for an agent, goes out too early if each line ends with Enter. In the terminal view of a Claude Managed Agents session opened by the `ant` CLI's `ant beta:sessions connect`, that key sends the input at once as a `user.message`. The line breaks are typed with Alt+Enter or Ctrl+J instead, and Enter is kept for the finished text.